Changing effort mid-conversation on Amazon Bedrock with Claude Opus 5.6, Sonnet 5.6, Fable 5.2 or Mythos 5.2 goes through the InvokeModel API. Claude Mythos 5.1 is covered on Claude in Amazon Bedrock instead, while Claude Fable 5.1 and Opus 5.5 are covered on both. The beta feature involved is per-message `effort`, set in the `output_config` of a system message. With InvokeModel, add `mid-conversation-output-config-2026-07-01` to the `anthropic_beta` array in the request body.